**I'm designing the placeholder table for our Compliance API Security posture reconciliation. When the endpoint shows an attestation we have no event for, what should the key be, and how far back do I search the feed?**

That case is row 10 of the daily check's decision table: the response has an `attestation`, and your SIEM holds no activity for the control or only activities older than `attested_at`. Key the placeholder, your stand-in for the missing activity, on both the control and `attested_at`.

Begin the Activity Feed re-read at your newest stored activity for that control. With none stored, begin at `attested_at`, inclusive. The 15 days you wait before storing and flagging the placeholder count from `attested_at`; on your first run for the organization, store it at once with no review.